**Skipping the staff survey**

Three months after an interior-design studio gave its staff claude.ai under Claude Enterprise, the director asks whether people actually use it. The studio's developer drafts a survey and starts building a small web form to collect the answers.

A view of this already exists. In a Claude Enterprise organization, the kind for using Claude apps such as claude.ai, the Analytics dashboard shows how people use Claude. An administrator opens it in claude.ai, at claude.ai/analytics.

The developer first tried the Claude Console, which he knows from API work. Its Usage and Cost pages show what a Claude Console organization uses and spends, which is a different question. If he later wants adoption data in code, the Analytics APIs report how people use Claude in Claude Enterprise.